**Q: If one page turns out to be fallout from another, can the agent record that link? I believe `caused_by_incident` in the cwc-workshops runbook is there for exactly this.**

That belief is right. In the `incident-triage-runbook` skill from the "Ship Your First Managed Agent" workshop in anthropics/cwc-workshops, the findings JSON saved to `/workspace/findings/<INCIDENT_ID>.json` ends with that field, and the template shows it as `null`:

```json
{
  "caused_by_incident": null
}
```

The agent sets it to another page's incident id when the service it investigated is a victim of that other incident. A page here means an on-call alert. The workshop's scenario has three of them firing inside half an hour, for inventory, checkout and cart, with no one yet knowing whether it is one problem or three.